**I set a different `ApiKey` via `WithOptions` on my C# `AnthropicAwsClient` and nothing changed. What am I missing?**

Cloud platform clients in the Anthropic C# SDK keep the credentials they were constructed with. The Bedrock, Bedrock Mantle, Foundry, Google Cloud and AWS clients, along with `AnthropicVertexClient`, settle how to authenticate at build time, and most use the `Authorization` header to do it.

In the releases of these packages that depend on version 13 of `Anthropic`, an `ApiKey` or `AuthToken` supplied through `WithOptions` is ignored. That explains why your copy still authenticates the old way.

To use a second key with `AnthropicAwsClient`, construct a new client and put the key in the `ApiKey` property of its `AwsClientOptions`.